Support contacts on the Claude Enterprise plan, the setting that selects who can reach Anthropic's human support team, has a prerequisite. The groups that will be designated must already exist in organization settings before configuration begins. Groups can be synced from the organization's identity provider through SCIM, or they can be created manually.